# Two places an effort level can be set in a Claude conversation

A Claude Messages API request has a top-level effort value in `output_config.effort`. On supported models, a beta feature called per-message effort adds a second place for a level: a `system` message inside the `messages` array. The two places behave differently when the level must go up or down partway through a conversation.

## Editing the top-level value

An application can send `high` at the top level on one request and `low` on the next. The risk is to the prompt cache, because a top-level change can invalidate all of it or part of it. Claude Fable 5.1 has a second drawback. Its earlier replies in the history were produced at the old level, and the model tends to stay consistent with them, so a top-level change steers it less reliably.

## Adding a system message

Per-message effort sets the level for later turns and leaves the top-level value alone. Nothing that comes before the new message is altered, so the cached prefix still matches. This is the preferred method for a change in mid-conversation.

Three things make up such a change:

1. A message with `role: "system"`, empty `content` and the new level in `output_config.effort` is added to `messages`.
2. The request sends the beta header `mid-conversation-output-config-2026-07-01`.
3. The top-level effort value is the same as on the previous request.

The added message looks like this:

```json
{"role": "system", "content": [], "output_config": {"effort": "low"}}
```

A request that adds this message and also edits the top-level value skips the third step and again puts the cache at risk.